A developer at a fleet maintenance company builds a timeline of moments when Anthropic staff viewed Claude content. Each record carries two times a few seconds apart, and she isn't sure which belongs on the timeline.

Access Transparency delivers these records as `anthropic_access` activities on the Compliance API Activity Feed, and each has two RFC 3339 timestamps:

```json
{
  "created_at": "2026-06-08T17:12:09.812446Z",
  "accessed_at": "2026-06-08T17:12:06.478035Z"
}
```

`accessed_at` is when the access occurred, so it suits her timeline. It might be earlier than the moment the activity becomes visible in the feed. `created_at` is when Anthropic recorded the event, about three seconds later in this excerpt.

Neither value is the moment of visibility. An event usually appears in the feed shortly after `created_at`, though it can lag, so her timeline may gain an entry whose times are already in the past.